`protect_signers: true` guards the trust root of the openshell-policy quickstart in anthropics/claude-quickstarts: with it set, the services refuse to run if their account could edit or replace `signers.yaml`, the file listing the signing-key entries. It goes with an ownership arrangement. The policy owner owns `policy/`, `agentpolicy.yaml` and the directories above them, and the services run as an account of their own that can write only `state/`. The `agentpolicy` commands `check`, `ceiling`, and `promote` and `shrink` with `--apply` are for a person who can write `policy/`.